**Properties returned by `exchangeRequiredFields`**

The TRES `exchangeRequiredFields` query, used by the tres-wallets-upload skill in the TRES Finance plugin for Claude Code, describes each credential field of an exchange with four properties:

```graphql
requiredFields(exchangeName: "<exchange_id_lowercase>") {
  name
  type
  description
  mapping
}
```

`name` is the credential field key. `description` is the human-readable label to show the user. `mapping` is the key used when constructing `platformKeys`, the credential value sent when the account is created; an example mapping is `platform_keys.api_key`. `type` determines the input type.